**Running an A/B benchmark of Claude Sonnet 5.5 against Claude Sonnet 5.6 with identical requests. Fair test?**

Only if those requests set effort explicitly. When the effort parameter is omitted on the Claude API, Claude Sonnet 5.5 runs at `high` and Claude Sonnet 5.6 runs at `medium`, so two identical requests start from different levels.

The gap matters because effort is the control for thinking depth, latency, and cost. Both models use adaptive thinking, in which the model decides how much to think, and effort steers that decision. To compare the models on equal footing, choose one level and send it to both. To preview what a plain model swap would do, leave the defaults alone and record that you measured `high` against `medium`.